Four small practices share an office and a freelance copywriter, who asks whether the same rules cover every newsletter he drafts. They do not, according to the SEC compliance checklist in Anthropic's Claude for Financial Advisors plugin (a July 2026 snapshot of the rules). Its first step is scope determination, which means identifying the sender: an SEC-registered RIA (registered investment adviser), a state-registered adviser, a dual registrant (both RIA and broker-dealer), or a broker-dealer only. That answer decides which rules govern. The checks drawn from the SEC's Marketing Rule are the test for whether something is an advertisement and sections 2–4 of the checklist: general prohibitions, performance advertising, and testimonials, endorsements and third-party ratings. Section 5, a list of language red flags such as "guaranteed" and "risk-free," applies to every firm type, so the copywriter checks all four newsletters against it.